**How roles work in Claude Team and Enterprise plans**

Every person in a Claude Team or Enterprise plan account has a role, and that role decides what they can see and do. Four roles are built in: User, Admin, Owner and Primary Owner.

All four share the everyday work. A User can create and modify chats and use projects, and so can an Admin, an Owner or the Primary Owner. Someone who only needs to chat with Claude and work in projects is fully served by the User role, because the higher roles add administrative permissions on top of those two abilities.

An important boundary runs between Admin and Owner. An Admin can bring regular members into the organization and remove them, but an Admin has no say over who holds authority. Inviting or removing an Admin or an Owner is reserved for Owners and the Primary Owner, and so is modifying anyone's role. An Admin who wants a colleague promoted from User to Admin has to ask an Owner or the Primary Owner to make the change.

Enterprise plans add a second mechanism called custom roles, which control feature access at the group level. A member whose role is set to "Custom roles" starts with no default permissions. Everything that member can do comes from the custom roles assigned to the groups they belong to, so the permissions of the four built-in roles say nothing about such a member's access. Custom roles are not available on Team plans.